**Q: I just started on a clinical operations team that uses Medidata, and a colleague mentioned there's a Medidata add-on for Claude. What does it actually give you?**

Medidata's MCP Connector for Claude provides two tools for Medidata users: Platform Help and Predictive Site Ranking. The Claude marketplace lists the connector under the name Medidata, with the description "Clinical trial software and site ranking tools."

Platform Help is for questions about Medidata's products, such as Rave EDC, Data Connect and Clinical Data Studio, and it works by querying Medidata's platform documentation. Predictive Site Ranking is for Intelligent Trials customers, who use it during protocol planning to predict which clinical trial sites align with their enrollment goals. The marketplace page has an "Add to Claude" link for the connector.